The built-in browser in Claude Cowork, part of the Claude desktop app, lets a user hand the web portion of a task to Claude. Anthropic's examples are filling in a form, pulling numbers from a dashboard, and working through a portal that has no connector. It requires no extension and no setup, and nothing from the user's own browser is shared unless the user chooses to share it.